Turning a plain description of an agent's job into a validated agent file takes several steps in the plugin-dev toolkit for Claude Code. The finished product is a markdown file with frontmatter, a system prompt, and a suitable model, color and set of tools, checked with `validate-agent.sh`. The raw material for it consists of an identifier, a systemPrompt and a whenToUse that includes examples. In Phase 5 of `/plugin-dev:create-plugin`, those three pieces are produced by the agent-creator agent from the description Claude hands it.